After his father leaves the hospital, a man notices how disconnected the arrangements for care at home feel, and he asks a friend in health technology whether anyone is working on it. The friend points to Tomorrow Health, whose Founder and CEO, Vijay Kedar, is quoted on Anthropic's Claude healthcare solutions page. Kedar names the cause this way: "Home-based care is becoming the center of gravity in healthcare but the infrastructure was never built for it." He says Tomorrow Health's frontier AI, powered by Claude, reimagines how care is coordinated, governed and delivered outside the hospital. In Kedar's words, it turns "fragmented processes into intelligent systems that can scale with patients' needs."